Every so often, the log panel of a meal-planning app shows an agent run that seems to begin in the middle. The app uses Claude Managed Agents through the TypeScript SDK. It sends the user's request for a weekly menu and only afterwards starts listening for what the agent does.

The order of those two steps is the cause. A session reports its activity as events on a stream, and the agent may process the kickoff event (the first message, which starts the work) and emit its first events before the app's consumer is attached. The app misses those events.

The rule is to always open the stream before sending the kickoff event. Call `client.beta.sessions.events.stream(session.id)` first, then `client.beta.sessions.events.send(...)` with the `user.message` event, and then iterate over the stream. SDKs in other languages follow the same shape.